Usage limits on paid Claude plans come in three kinds. The session limit resets every five hours, and most paid plans have it together with a weekly limit. The Ultra plan has a weekly limit, but verified Ultra accounts don't have a five-hour limit. The third kind is a separate weekly limit for Fable, which applies to the Max and Ultra plans.